For an application that sends text and images and expects text back, the two size limits to check are the context window and the maximum output. With a 1M-token context window and up to 128K output tokens on the synchronous Messages API, Anthropic's legacy model Claude Opus 5 (Claude API ID `claude-opus-5`) handles that combination of text-and-image input and text output.